Claude Fable 5 was described by one customer as delivering "more capable engineering in fewer turns than prior models." The same customer said the model handles the complex multi-agent workflows that its employees run daily in Claude Code. This is the customer's own assessment, and it is quoted on Anthropic's Claude for financial services page.